Deepgram's restaurant and drive-thru team is the most productive group at Deepgram, a company that builds speech-to-text, text-to-speech and voice agent products. Anthropic's case study of Deepgram reported that roughly 95% of this team's code was written by Claude. The same account noted that one new hire shipped 40+ substantial pull requests in six weeks.